**Q: I've onboarded a lot of analysts and they all trip on the same things, timezones especially. My understanding is that data-context-extractor has a question aimed at exactly that. True?**

True. One of the core questions in the data-context-extractor skill, which sits in the Data Analyst plugin in Anthropic's anthropics/knowledge-work-plugins repository, is titled Common Gotchas. Claude asks, "What mistakes do new analysts typically make with this data?" Timezone issues are one of four things it is told to listen for. The other three are confusing column names, quirks in how NULL values are handled, and the difference between historical tables and current state tables. The question comes up in Bootstrap Mode, the mode that builds a new company-specific data analysis skill.